**Q: How long should my client wait on a quiet MCP `events/stream` before giving up? I was going to reuse my normal request timeout.**

Don't reuse it. The MCP Events extension (SEP-3415, created 2026-10-05) says clients SHOULD NOT apply their default request timeout to `events/stream`, because the heartbeat is the liveness signal. A client SHOULD consider the stream dead, and reconnect with its cursor, once it has received no message for three times the granted `heartbeatMs`, counted from `notifications/events/active`. With a grant of 15000 ms, that is 45 seconds of silence.

stdio works differently: end of file on stdout tells you the server died. There the heartbeat only advances the cursor, so a server MAY grant a longer interval.